`HookMatcher` entries in the Python Claude Agent SDK are listed under an event name in the `hooks` option, and one event can hold several. The example registers three independent checks on `PreToolUse`, the event before a tool call, each with its matcher omitted. `authorization_check`, `input_validator` and `audit_logger` stand for callbacks you define. TypeScript uses plain objects for the same list: `[{ hooks: [authorizationCheck] }, { hooks: [inputValidator] }, { hooks: [auditLogger] }]`.

```python
options = ClaudeAgentOptions(
    hooks={
        "PreToolUse": [
            HookMatcher(hooks=[authorization_check]),
            HookMatcher(hooks=[input_validator]),
            HookMatcher(hooks=[audit_logger]),
        ]
    }
)
```